**Side effects of bumping a schema `Version` in the Anthropic Terraform provider?**

Two come with every bump, according to the REVIEW.md of anthropics/terraform-provider-anthropic. First, `terraform state show` fails until the first apply. Second, an older provider cannot read state that the new one has written. When the bump is part of a break that comes with a state migration, meaning the same pull request migrates existing state and shows that the exception's conditions hold, both effects are allowed. So is the fact that users may still have to edit their configuration. Reviewers are told to review the migration itself rather than block the change.